**`awsSessionToken` and its three sibling options (TypeScript)**

`awsSessionToken` passes the token of temporary AWS credentials to `AnthropicBedrock`, the default export of `@anthropic-ai/bedrock-sdk` that calls Claude on Amazon Bedrock. It sits beside `awsAccessKey`, `awsSecretKey` and `awsRegion`.

```typescript
import AnthropicBedrock from "@anthropic-ai/bedrock-sdk";

const client = new AnthropicBedrock({
  awsAccessKey: "<access key>",
  awsSecretKey: "<secret key>",
  awsSessionToken: "<session_token>",
  awsRegion: "us-west-2"
});
```

Dropping `awsRegion` changes where requests go. The TypeScript SDK then reads `AWS_REGION`, and with that variable missing it picks `us-east-1`. It never consults `~/.aws/config` for the region.